**Q: We upload our plugins as ZIP files, with no Git sync. What are the steps to wipe a file from a plugin's whole history in our Claude organization?**

In a manual marketplace (one where you upload plugin ZIP files yourself) on a Claude Team or Enterprise plan, every version is kept, so you replace the plugin outright:

1. Open Organization settings > Plugins & skills and delete the plugin from the "Inventory" tab.
2. Upload the fixed plugin.
3. Set its access again.

Don't skip the third step. Until you set access, the re-uploaded plugin uses the marketplace's default access, which may differ from what you had before. If the file held a password or key, change it before you start, since people may already have copied it.